**`output_config={"effort": ...}` as the replacement for `budget_tokens`**

`output_config={"effort": ...}` steers how hard Claude Sonnet 5.5 thinks. Its levels are `"low"`, `"medium"`, `"high"`, `"xhigh"` and `"max"`, with `"high"` as the default. Combined with `thinking={"type": "adaptive"}`, it takes the place of the legacy `{"type": "enabled", "budget_tokens": N}` configuration and clears the 400 error that this configuration causes on the model. The corrected request in the Anthropic Python SDK:

```python
import anthropic

client = anthropic.Anthropic()

response = client.messages.create(
    model="claude-sonnet-5-5",
    max_tokens=4000,
    thinking={"type": "adaptive"},
    output_config={"effort": "medium"},
    messages=[{"role": "user", "content": "Explain quantum computing."}],
)
```